A purchasing coordinator at a furniture maker wants suppliers to see their open orders and send back delivery details. Her colleagues should use the same tool, and it ought to look like it comes from her company.

Millentic Interfaces, the internal apps that Claude builds through the Millentic connector, have properties that match each wish. They run on the company's live data. They can include forms, which gives suppliers a place to enter details, and they can trigger automations. Their appearance follows the company's brand.

Sharing works in two directions, according to Millentic's Claude marketplace listing. The coordinator can share an Interface with her team, or she can give guests outside the company access to only what they should see. Her suppliers would be such guests.